Your own retry logic isn't needed for batched Claude requests that fail because your encryption key is out of Anthropic's reach, as in an outage of your key management service (KMS). Those requests are retried for you while the customer-managed encryption key (CMEK) remains unreachable. The retrying has an end point: it stops when the key is available or when the batch expires. The Message Batches API provides this behavior.